**Glossary: Terms Met When Applying to Anthropic Through a Vendor**

**Vendor link.** A link handed to a company by a software vendor whose product runs on Claude, for example a customer support tool or a coding assistant. The link is meant for companies that the vendor asked to apply for zero data retention or Enterprise Frontier Safeguards. Without such a request, a company follows the standard process called "Apply for Enterprise Frontier Safeguards".

**Verification Portal.** The Anthropic site where organizations apply to programs, and the place where a vendor link opens. Applicants must be established organizations that Anthropic can verify from public records. A review can run for several weeks.

**Platform or partner.** The portal's two names for the software vendor.

**Covered Models.** The Claude models that require data retention.

**Data retention exemption.** An outcome of approval under which Covered Models run under the vendor's Legacy zero data retention (Legacy ZDR). The vendor must have Legacy ZDR and must have finished its own steps with Anthropic. Cyber Verification Program requests fall outside the exemption.

**Enterprise Frontier Safeguards (EFS).** A beta program offered under the customer's agreement with Anthropic. Examples of that agreement are the Internal use only terms, the Commercial Terms of Service and the Service Specific Terms.

**Bucket and key.** Two resources that the customer company holds itself when it gets EFS through a vendor. The vendor assists with the setup.

**Safety Case.** An item that the customer's own team reviews, each time, when EFS runs through a vendor.

**Enterprise Data Controls.** A feature whose coverage doesn't extend to requests sent through a vendor.